**When an MCP scope challenge lists only new scopes**

A challenge from a Model Context Protocol (MCP) server may leave out scopes that were granted earlier, since servers have no obligation to repeat them. The client combines the two sets itself: it asks for everything it requested before plus the scopes just challenged. SEP-2350 clarified this behavior in the specification revision dated 2026-07-28, describing it as scope accumulation in the step-up authorization flow.